Omar supports the phones at a shipping brokerage. His report shows the fax history of one Zoom Phone extension, and his manager now wants the history of the whole account plus the details of individual entries. The app currently requests `phone:read:list_fax_log` with nothing after it.

That unsuffixed string is listed for only one of the three endpoints. The granular OAuth scopes reference in the Zoom plugin for Claude, which records the permission strings (scopes) per endpoint, gives these:

- "Get extension's fax logs": `phone:read:list_fax_log`, `phone:read:list_fax_log:admin` and `phone:read:list_fax_log:master`
- "Get account's fax logs": `phone:read:list_fax_log:admin` and `phone:read:list_fax_log:master`
- "Get fax log details": `phone:read:list_fax_log:admin` and `phone:read:list_fax_log:master`

The second and third endpoints have no unsuffixed version. For the wider report, Omar needs the `:admin` or `:master` form of the scope.